**The `mcp__<server_key>__<tool_name>` naming pattern**

`mcp__<server_key>__<tool_name>` is the name that a custom tool receives in the Claude Agent SDK for Python once it is bundled with `create_sdk_mcp_server`. The `server_key` part is the dict key used in `mcp_servers={...}`, and `tool_name` is the tool's own name. A tool called `tool_name` on a server registered under the key `"myserver"` becomes `mcp__myserver__tool_name`. That full form appears in `allowed_tools` and in a sub-agent's `tools` list.

```python
options = ClaudeAgentOptions(
    mcp_servers={"myserver": my_server},
    allowed_tools=["mcp__myserver__tool_name"],
)
```